# Worked example: taking an internal sign-in app public

A team builds a scheduling tool and adds Sign in with Claude, a beta feature backed by an OAuth app in the Claude Console. The app follows the standard review path.

**First test.** Priya, who created the app, signs in as its first test user. She looks for the app's name on Claude's approval page and confirms that the token response carries an `id_token`. Both checks pass.

**Internal release.** At first only members of the team's Console organization need the tool. Priya opens **Settings**, selects the organization under **Who can link**, and saves. No review takes place, and the status reads **Active**. A customer outside the organization can't sign in, which is the expected behavior of this setting.

**Planning the opening.** Months later the tool is ready for customers. Anthropic has never approved the app, so **Any Claude user** isn't offered. That option requires approval and a homepage on a proven domain. Priya will use **Test users only**, and she knows that opening the app can cut off members until approval.

**Starting DNS early.** Publishing may ask her to prove that the team controls the homepage's domain. As DNS changes can take as long as 48 hours, she gets the TXT record days ahead from **Prove your domain** in the checklist on the app's page, and adds it to the domain's DNS.

**The switch.** She selects **Test users only** and lists the 10 members who depend on the tool most, which is the list's maximum, under **Test users** before she saves. Then she begins publishing. If the dialog box shows **Prove your domain**, she clicks **Check**, waits for **Proven**, and clicks **Continue**.